Fabric stock at a garment maker is tracked in a system that lives on the office network, exposed to tools through a private Model Context Protocol (MCP) server. A contractor is building an agent with Claude Managed Agents to draft reorder suggestions, and for now she feeds it a hand-copied inventory snapshot because the agent can't reach the server.

What fits is MCP tunnels on Claude Platform. An MCP tunnel gives Claude a path to a private MCP server, and Claude Platform is the product to choose for apps and agents built with the Messages API or Claude Managed Agents. The tunnel's connections start inside the network, so the office firewall needs no inbound rules.

On Claude Platform the feature is a research preview. The contractor's first step is to request access to that preview, and she then sets up the tunnel for Claude Platform.